**Worked example: following a normalization write**

This example uses placeholder options A, B and C to show how the configuration interaction audit in the Claude Security plugin for Claude Code (stage 3 of its attack-surface-analysis skill) moves from a code connection to a truth table.

Suppose that, during configuration load, setting option A causes the loader to overwrite the internal value of option B, and B is read in the guard of a security check. The audit calls this a normalization write. It treats such writes as a frequent source of connections between options, since each later read of B returns the overridden value and nothing marks that an override took place.

The write puts A and B on the interaction map, which joins options only where the code joins them. The other recognized connections are a predicate naming both options, a read site of one reachable only under a value of the other, a shared enforcement point or protected resource, and one logical setting writable from multiple sources through precedence. Claude records the connecting code and analyzes the pair; unconnected combinations are not analyzed.

Next Claude works backward from the enforcement point, the place where the check executes. It extracts the condition under which the check runs, applies the resolution order and the write, and expresses the result over the values the operator set, because those pre-normalization values are what the operator reasons about. If B is numeric, Claude reduces it to security-distinct classes such as zero, unlimited or empty; an enum is reduced to its value classes. Because real guards reference few options, the table is small and Claude evaluates all of it.

If the pair analysis shows option C in the same guard, the audit escalates to the triple A, B and C. Without such a third term it stays at the pair and never enumerates triples blindly.